**I'd like to read through the Contract Reasoning server code. So there's nothing to compile, and what's in the folder is what actually runs?**

Right. The server for the Contract Reasoning skill lives in the Claude for Healthcare plugin's `servers/documents/` directory as plain runnable `.mjs` files. It uses `node:sqlite` for its database and has no build step, and the plugin's `.mcp.json` runs `src/index.mjs` directly.

You need Node.js ≥ 22.13 on your PATH, and the server checks this at startup. It runs with no install at all. Running `npm install` in `servers/documents` adds liteparse, the extractor that is required for scanned PDFs and for DOCX, XLSX and PPTX files.